**Priority areas 3 to 5 of the MCP roadmap**

"Agent Identity and Enterprise-Ready Security," "Improved Primitives" and "Improved SDK Developer Experience" are the third, fourth and fifth priority areas in the Model Context Protocol (MCP) roadmap last updated 2026-11-16. Each names a direction in which the Core Maintainers and Working Groups intend to move the protocol. None of the three is a firm commitment. The roadmap records current thinking, so an item in any of these areas may shift in priority, arrive in a different form than described, or be deferred.